With a polished specification document and no running code, a standards engineer plans to submit her optional Model Context Protocol (MCP) feature for review this week. Under SEP-2133, the MCP extensions proposal created 2025-01-21 and now Final, she is not ready yet. An Extensions Track SEP, the proposal type for official extensions, MUST have at least one reference implementation in an official SDK before review, which shows that the extension is practical and implementable. It SHOULD also have been discussed and iterated on in a relevant working group before submission. Her order of work is to take the draft to a working group, build the implementation in an official SDK, and then seek review. The Core Maintainers review it and hold final authority over whether it becomes an Official Extension. The current specification supersedes SEP-2133 where they differ.